Once a workflow is retired, or a Skill's evaluations fail consistently, the organization should deprecate that Skill. A workflow that has merely changed, or scores that have slipped, lead to an update, and the resulting version is promoted only when the entire evaluation suite passes. These rules make up the iterate or deprecate step in the lifecycle of Agent Skills for Claude.